A Client ID Metadata Document (CIMD) is something a Model Context Protocol (MCP) server can use for OAuth instead of Dynamic Client Registration. Claude Code supports servers that work this way and discovers them automatically. If that automatic discovery fails, register an OAuth app through the server's developer portal first, then provide the app's credentials when you add the server to Claude Code.